Someone building a long-running agent on Claude has several ways to manage its context: memory, compaction, and tool clearing. Choosing among them depends on when each one applies, what each one costs, and how they work in combination. The Claude Cookbook at platform.claude.com/cookbook compares the strategies on those three questions in a March 2026 recipe called "Context engineering: memory, compaction, and tool clearing."